# The three checks between a plugin and Anthropic's directory

A plugin bundles skills, MCP connectors, commands, and agents in one folder. Before Anthropic's directory lists it, the plugin is checked at three points, and they differ in where they run and in what they cover.

The first is a Claude Code command that runs on the developer's own machine, ahead of the push to GitHub:

```bash
claude plugin validate ./expense-reports
```

Its scope is syntax and schema errors. If the manifest (`.claude-plugin/plugin.json`) and the component files parse, the output is `✔ Validation passed`. If they don't, the command names the field that needs fixing.

The second is the **Validate** button in the developer portal at claude.ai/directory/manage, which runs every validation check. The portal therefore checks more than the command does. The directory's own checks, such as those on the README, the license, and the name, run in the portal and are not part of the command. A plugin whose manifest parses can pass locally and still be blocked for having neither a `LICENSE` file nor a `license` field in `plugin.json`.

The third is a scan that follows submission. It goes over the plugin's files again and adds a security scan.

System files are another cause of a block. Validation blocks any plugin that contains `.DS_Store`, `Thumbs.db`, `desktop.ini`, or `__MACOSX` entries. Remove them from the plugin folder and add them to `.gitignore` before committing.